An owner whose preferred tool is missing from the forecast's connector list, or simply isn't connected, still has a route to using it, since the named connectors such as QuickBooks, Xero, Stripe and Shopify are only the tested paths. The route starts with a check of the connector directory, falls back to Zapier, and rules out building by hand against a raw API. Anthropic's cash-flow-snapshot skill, in the Small Business plugin, has Claude offer this as `build-connector`.